**Can I write the verification setup for Anthropic's account linking ahead of time from my own script?**

Get it from the portal instead. Open https://portal.anthropic.com/linked-accounts in Anthropic's Verification Portal and click **Link account**. Select your cloud, enter the account's ID, and click **Next**. The portal then shows the setup for that particular account.

Run that setup in the account you entered, exactly as displayed. Verification checks for exactly that setup, so a homemade or adjusted version isn't what it looks for. If someone else administers the cloud account, send them the commands. Once the setup finishes, click **I've granted access**, say what the account is used for if the portal asks, and then click **Verify**.